An `admin` caller, or any other caller that can read every vault, is the one to use for a preparatory step before rolling back an upgrade of self-hosted Claude Managed Agents. With it, save the record that the API holds for each active `wag` credential. A `wag` credential is the vault entry, holding an MCP server URL and an optional scope, used by workload authorization grants (beta), through which the server obtains an OAuth access token for an agent. The saving happens before the rollback begins.